**Would a new API key fix my flagged message reads?**

*They come back from the Compliance API as 404 `Not found`, so I was about to create another key.*

A new key is the wrong credential for that call. Reading a flagged message through the Compliance API takes an access token for flagged messages, sent instead of an API key. The bare `Not found` body, with type `not_found_error`, is how the API usually responds when a request doesn't carry a credential it accepts, so it can look as though the message is missing.

Send the access token and repeat the read. If the 404 continues with the token in place, something else is responsible, because other causes for failed message reads are possible.